**Plain "Yes" in both eligibility columns**

No qualifier is attached to three Claude API features: each is fully eligible under zero data retention (Legacy ZDR and the beta Enterprise Frontier Safeguards ZDR) and under HIPAA readiness. The usual model condition remains, since a Legacy ZDR "Yes" reaches a Covered Model only when your organization qualifies to use it under that arrangement. Two of the features work on `/v1/messages`, namely citations and search results supplied through a `search_results` source. The third has its own endpoint, `/v1/messages/count_tokens`, and is token counting.